# Canceled or blocked: two connector review outcomes compared

"Canceled" and "blocked" describe different situations for developers who want Claude to offer **Continue with Claude** to people adding their connector. That feature, sign-up from your connector, is in beta as part of Signing in with Claude, and its behavior can change during the beta. The table sets the two situations side by side.

| | Canceled | Blocked |
|---|---|---|
| Cause | A change to the OAuth app started a review | The Claude Console organization has a data setting such as zero data retention, HIPAA readiness or a customer-managed encryption key |
| Effect | The open connector review request is canceled | Connectors can't be submitted in the Console |
| What you see | Connectors are back at **Test link only** or **Not approved** | Console submission is unavailable to the organization |
| Remedy | Request the review again after the app's review ends | Contact Anthropic support |

The causes sit in different places. A cancellation comes from the OAuth app, meaning the one that the live server uses, not a test app. A block comes from the organization that the Console account belongs to.

Each remedy fits only its own column. Waiting for an app review to finish is the answer to a cancellation and does nothing about an organization's data setting. An organization with HIPAA readiness, for instance, takes its connector to Anthropic support in place of the Console's submission flow.

The three data settings in the table are examples rather than a complete list. When a data setting of that kind is what prevents submission, Anthropic support is the route.